**Q: We run several managed settings sources in merge mode for Claude Code. Do the sandbox AWS pairs from each one get combined?**

They stopped being combined in Claude Code 2.1.257. That release changed the behavior of this setting for two keys:

```
managedSourcesBehavior: "merge"
```

The keys are `sandbox.credentials.awsPairs` and `sandbox.ripgrep`. Each is now taken whole from the highest managed source that sets it, where earlier versions combined the values from the different sources. If two of your managed sources both set `sandbox.credentials.awsPairs`, the higher one supplies the complete value and the lower one's entries are not added to it.